**Q: My `ant` command succeeded, so the body I piped in must have been received, right?**

Success doesn't prove that. The `ant` CLI for the Claude API checks stdin once, for up to 10 ms, and skips it if nothing has arrived. What follows a missed body depends on whether a required field is now absent.

If one is missing, `ant` usually fails with a `Required flag` error. If no required field is missing, for instance because flags supplied them all, it sends the request without your body and prints no warning. The call can then succeed while everything in the body was dropped.

To avoid the silent case, give `ant` input that is ready when it launches: a heredoc, `< file`, or a here-string (`<<<"$body"`) in bash or zsh.